A contractor is building a Windows desktop app that joins Zoom meetings for a tutoring company. His C++ listener classes keep failing to compile, and he wants one reference that says which callbacks he has to write and how.

The partner-built Zoom plugin in Anthropic's knowledge-work-plugins GitHub repository has that reference. The plugin is a Claude plugin for planning, building and debugging Zoom integrations, and it includes a "Virtual Method Implementation Guide" for the Zoom Meeting SDK on Windows. Inside `partner-built/zoom-plugin`, the file is:

```
skills/meeting-sdk/windows/references/interface-methods.md
```

The guide shows how to find the methods that the SDK's interface classes require and how to implement them correctly. It states four rules, gives three ways to discover required methods, and lists every required method of `IAuthServiceEvent` and `IMeetingServiceEvent`.